PayPal's MCP server, listed as a connector in the Claude marketplace, includes three dispute tools: `list_disputes`, `get_dispute` and `accept_dispute_claim`. MCP is short for Model Context Protocol, and the server enables AI agents to interact with the PayPal platform. Going by their names, two of the tools retrieve disputes and the third accepts a dispute claim.